**Who links a Foundry organization for customer ZDR?**

*Short question:* We use Claude on Microsoft Foundry. End customers will apply to Anthropic for zero data retention (ZDR). How do I link our Foundry organization?

*Answer:* Ask your account team to link it. While you're talking to them, ask a second question: how to send the traffic of approved end customers. On cloud platforms, Foundry included, ZDR can cover a whole account, project, or subscription, so it may reach beyond the approved customers. Have this conversation before accepting the Platform Zero Data Retention terms, as the team might need to set up access first. You still create user profiles and enrollment links from an organization on the Claude API.